The MCP Enterprise Interest Group, part of the Model Context Protocol (MCP) community, brings enterprise practitioners together to record gaps in the protocol as problem statements and structured recommendations. It channels that material to the relevant Working Groups, which do the specification work. Surfacing protocol-level requirements is the group's core mandate, and maintaining a general best-practices catalog is not. Governance and best-practice patterns are documented only where they reveal a protocol-level gap.